To find out how much each developer spends on Amazon Bedrock through Claude apps gateway, give the gateway a role to assume on each developer's behalf. Create an additional IAM role, in the same AWS account or another one, that carries the Bedrock permissions and trusts the gateway's own principal (its ECS task role or EKS IRSA role). Allow that principal `sts:AssumeRole` on the new role. Finally, on a gateway running Claude Code v2.1.281 or later, configure the Bedrock upstream with `assume_role` and `session_name: email`.